Waiting for Anthropic to nudge you about an unanswered Safety Case can let it close as `window_ended`, meaning no valid response arrived within 7 calendar days of `created_at`. No automatic reminder goes out for a case that lacks a file in your Case bucket (the cloud bucket you own, to which Anthropic can write case files). Teams using the Safety Cases API, a beta part of the Compliance API, should watch cases whose `status.type` is `open` and not count on a Safety Notice.